For planning, booking and managing business travel from within Claude, the Claude marketplace lists a dedicated plugin. Its description opens with the sentence "Book business flights and hotels right inside Claude." The name of that plugin is Otto Travel, and its page can be found at claude.com/marketplace/plugins/otto-travel.